# A note to a new teammate on our Claude connector

Welcome. You'll be maintaining the part of our invoicing product that lets people sign up with Claude while adding our connector. Signing in with Claude is in beta, so expect details to move.

Start from the customer's side. Someone finds our connector in the Connectors Directory, or Claude suggests it in a chat. On adding it, they see a dialog box with **Continue with Claude** and **Use a different login**. The first choice is how a person with no account with us becomes a user without leaving that flow.

Either way, Claude then sends a request to our authorization server asking for access to that person's account with us. You might expect one variant for the directory and another for suggestions. There is only one: every place that displays the dialog box produces the same request, which is why we have a single handler.

Please treat two pages as ours in the full sense. The feature requires that we control the authorization endpoint and the login page, and that would remain true if we moved them to a hosting vendor. We also need the permission screen, where a person allows an OAuth client such as Claude to access their account with us. Don't remove it in a redesign.

Finally, some properties of our listing are conditions of the feature:

- The connector is remote.
- The listing is Verified. A Community listing wouldn't be eligible.
- It is published and has one server address.
- **Authentication requirement** is **Always required**.

If anyone proposes a second server address or looser authentication, raise these conditions before the change is made.